An instruction given mid-conversation in a `role: "system"` message can lapse after the history is summarized, and a tool added or removed there can lose that change as well. This occurs when the system message, or its `tool_addition` or `tool_removal` block, fell within the summarized range. Only tool changes have a way through, namely a `tool_changes` field on the summary block, and text instructions have no such exception. The cutoff point is adoption of the `compaction` block from Claude API on-demand compaction (beta `compact-2026-09-04`), meaning the first request that sends the block instead of those messages.